After a rollback, an operator runs the normal server `helm upgrade` for self-hosted Claude Managed Agents on Kubernetes and sees that the replica count is still zero. This is what happens to autoscaled servers that were stopped, and the same holds after an upgrade or a restore. Starting them takes two runs of the command in a row. The first switches autoscaling off and asks for two replicas, using options that must stay on any retry of a failed attempt:

```bash
--set server.autoscaling.enabled=false --set server.replicas=2
```